Ines maintains a small set of shortcuts for her data team and wants one place that lists every setting she can put at the top of a Claude Code slash command file. She keeps guessing at field names and would prefer a specification.

That specification lives in the GitHub repository anthropics/claude-plugins-official. The plugin-dev plugin there has a command-development skill, which gives guidance on creating Claude Code slash commands, and among its reference files is `frontmatter-reference.md`. The skill's README describes it as "Complete YAML frontmatter field specifications". Frontmatter is the YAML metadata at the start of a command file. Ines can open it at `plugins/plugin-dev/skills/command-development/references/frontmatter-reference.md`, where fields such as `description`, `allowed-tools`, `model` and `argument-hint` are each given with their type, default, purpose, examples and best practices.